**Question:** A developer told me Claude Desktop can't kill anything on our SSH server unless they open a session there. So idle-session cleanup can't touch running Claude Code processes?

**Answer:** It can. At startup, Claude Desktop on third-party (3P) reconnects to the hosts the user used most recently, no matter how long ago, so it may be connected without anyone opening a session. When `codeSessionRetentionIncludeSshAndWsl` is `true` (Claude Desktop 18.19841.0 or later) and an idle session on a connected SSH host is due for deletion, the app first ends that session's Claude Code process if it knows of no work in it. Work inside the process that the app can't see ends along with it. WSL is different: there the app leaves the process running.